Someone who stops partway through drafting a clinical trial protocol does not have to begin again. Progress sits in waypoint files, which are JSON and markdown records stored under `waypoints/`, and restarting picks the work up at the step after those detected as complete. The restart can happen at any time, and the skill's instructions describe the outcome as "No data loss". That interruption design belongs to the clinical-trial-protocol-skill in the anthropics/life-sciences GitHub repository.